An analytics engineer at a hotel group wants the skill that describes her company's data to include guidance on the flavor of SQL her warehouse uses. She is unsure where that goes and whether it must be written from nothing.

In the data-context-extractor skill, part of the data plugin in Anthropic's anthropics/knowledge-work-plugins repository, the template for a generated data analysis skill puts this first, right under the title:

```markdown
## SQL Dialect: [WAREHOUSE_TYPE]

[INSERT APPROPRIATE DIALECT SECTION FROM sql-dialects.md]
```

The heading carries the company's warehouse type in place of `[WAREHOUSE_TYPE]`. The body is filled by inserting existing material: the appropriate dialect section from the file `sql-dialects.md`. For the hotel group, that means naming its warehouse in the heading and putting the matching part of `sql-dialects.md` beneath it.